**Keeping track of withdrawn tools after compaction**

When the beta Messages API replaces a range of messages with a summary in a `compaction` block, a tool may have been withdrawn somewhere inside that range. With the compact-2026-09-04 beta, the withdrawal can be reported in the block's `tool_changes`, whether it concerns an entry of the request's `tools`, a single MCP tool or a whole MCP toolset. The caller returns the record without edits. Such a record is a `tool_removal` entry, or `BetaResponseToolRemovalBlock`.